A Claude Code champion, the engineer who helps a team adopt Claude Code, keeps the role sustainable with three practices. Wins are captured in the moment with a screenshot and one or two sentences, not turned into formal write-ups. A question is answered publicly once, and the champion links back to that answer when it comes up again. In the weekly show-and-tell thread, the champion posts only the opening prompt, and the team supplies the content.